**Letting the API choose the cache point**

Developers who want cheaper rereads of repeated request content, but don't want to decide where the cached prefix ends, can leave that decision to the Claude API. A single `cache_control` field set at the top level of the Messages API request, instead of on an individual item such as the last tool definition, is enough, and the API then positions the cache point itself. This form of prompt caching is called automatic caching.